Whether Claude sees a comment in CLAUDE.md depends on how the file reaches it. Through auto-injection, the comment is hidden; through the Read tool, it can still be seen. This rule covers HTML comments, written as `<!-- ... -->`, and it took effect with Claude Code version 2.1.72.